Fatima leads an adoption program and wants to know which Claude tools her colleagues actually use: the chat app, the coding tool, the Slack assistant or something else. Surveys have given her vague answers.

Grouping by `product` on the Claude API's Get Token Usage By Dimension endpoint (beta; `read:analytics` or Admin API key) shows usage per product surface:

```
GET /v1/organizations/analytics/usage?starting_at=2026-03-01T00:00:00Z&group_by[]=product
```

Values include `chat`, `claude_code`, `cowork`, `office_agent`, `claude_in_chrome`, `claude_design`, `claude_tag`, `chat_cowork_unified`, `claude_meetings` and `science`. `claude_tag` is Claude Tag, the Claude product in Slack, and `science` is Claude Science. She may also see `cc_security_autopatch`, which is work Claude Security runs for the organization.

`group.product` can be null when usage cannot be attributed to a known surface, and some unattributed usage is reported as "other", so her report should handle both.